`unset ANTHROPIC_AUTH_TOKEN` lets you keep using a shell after an `ant` CLI sign-in with the `org:admin` scope to a Claude Console organization.

```bash
unset ANTHROPIC_AUTH_TOKEN
```

Follow it by setting `ANTHROPIC_API_KEY` again, if you use that variable. Closing the shell is the alternative and also undoes the changes, because the sign-in's `unset` and `export` commands altered environment variables only in the shell that ran them.